The audit log export and the Activity Feed help a Claude Enterprise organization catch a gap in the beta Admin API sign-out, `POST /v1/organizations/users/{user_id}/sign_out`. A sign-in that's already under way can finish during the request or up to 5 minutes after it. If either record shows the person signing in after the request, send the request again. Sign-ins to apps such as Claude Code aren't recorded there, so if the person was signing in to one, resend after 5 minutes.